`context_management`, the request field that configures context editing (beta header `context-management-2025-06-27`), is also accepted by the Claude API token counting endpoint. Context editing is the server-side removal of old tool results or thinking blocks before a prompt reaches Claude. Sending the same edits to token counting previews their effect on prompt size:

```json
{
  "input_tokens": 25000,
  "context_management": {
    "original_input_tokens": 70000
  }
}
```

Here `input_tokens` is the count once the edits have been applied, and `context_management.original_input_tokens` is the count before anything was cleared.